Starting points for a Claude Enterprise MCP tunnel migration pair with three actions:

- **Release 3.0.0 or later**, whether or not it was upgraded from alpha: the regular upgrade to a new release.
- **A `3.0.0-alpha` release of the chart:** the upgrade for alpha releases.
- **Helm chart 2 or earlier, or the research preview's Docker Compose file:** replacement of the tunnel.

The tunnel's page in **Organization settings > Tunnels** shows which one applies, and using another starting point's steps can cut the tunnel off.